To put an agent on a cron schedule with Claude Managed Agents, send a `POST` to `/v1/deployments`; that operation is CreateDeployment. When the configuration later needs changing, send another `POST`, this time with the deployment's ID in the path: `/v1/deployments/{deployment_id}`. That second call is UpdateDeployment. Since Managed Agents is in beta, both requests need the `anthropic-beta: managed-agents-2026-04-01` header.